**Question from a Java developer:** I'm handling credential objects from the Claude Tag API with the Java SDK and can't find the usual accessor for the object type. Also, how do I tell its ID from the Bundle's?

**Answer:** In Java the `type` field is read through `_type()`, and for a Bundle credential its value is always `bundle_credential`. The credential's own `id` starts with `apc_`. The ID of the Bundle it belongs to sits separately in `bundle_id`, which Java exposes as `bundleId`. One more field worth mapping is the boolean `read_only` (`readOnly` in Java): it is `true` when you are looking at a read-only credential. All four appear in responses in addition to the fields you sent. The Claude Tag API is in beta for Claude Enterprise organizations only.